**Steps in the `inspection-to-capa` chain, and what kicks it off?**

The `inspection-to-capa` skill in the Claude for Manufacturing plugin has seven steps:

1. An inspection result or a suspect lot starts it.
2. Write the nonconformance.
3. Search history for the same problem.
4. Read prior tickets, inspection data and production history together on one timeline.
5. Propose ranked candidate causal chains.
6. Draft the 8D, the eight-discipline corrective-action report.
7. Produce the customer-facing pack with a redaction pass.

The starting finding can be inspector notes, an inspection export, an operator report or a customer complaint. It can arrive in conversation, through Microsoft 365, or as pasted text.